**Q: Our gateway expects an auth header on inbound calls. Can Claude's Inference hooks send one, and can I edit just that one value later?**

Sending one is supported. Under **Custom request headers**, a Claude Enterprise organization can set up to 16 static headers. They go out with every verdict request, so your AI security server (the service that answers allow or deny) can authenticate the caller.

Editing one value alone isn't possible. Header values are stored encrypted and are write-only: after you save, only the header names are displayed, and the values are never shown again. Saving any change to the headers therefore requires re-entering every value, so have all of them on hand before you start an edit.